**I assumed the Steadybit connector for Claude works on some shared demo environment, not our real setup. Is that right?**

No. The Steadybit connector lets Claude work with your own Steadybit tenant, meaning your own instance of the Steadybit reliability and chaos engineering platform. Within that tenant, Claude can do three kinds of work. It can explore what you run, it can design chaos experiments and execute them against those systems, and it can interpret the results once a run has produced them. Access is scoped to your own permissions, so Claude sees the part of the tenant that you can see.